While practicing for one Contracts case, Nadia notices that her trouble runs wider than tomorrow's reading, because she is unsure of the whole topic. The case also states a rule she ought to know by heart.

Anthropic's claude-for-legal repository covers both situations in the Law Student plugin's `cold-call-prep` skill. If prep surfaces a weak spot in the subject, not just the one case, Claude is told to follow with the plugin's Socratic drilling skill, naming the subject:

```
/law-student:socratic-drill [subject]
```

Separately, if the case's rule is one the student should memorize, Claude is to offer to add it to the flashcard deck. Each step has its own condition: a subject-wide weakness triggers the drill, and a rule worth memorizing triggers the flashcard offer.